Experimental features and new model capabilities on Claude Platform can be accessed ahead of their inclusion in the standard API by means of beta headers. Vaults, where Claude Managed Agents stores third-party credentials for end users, are at this beta stage. A developer who creates a vault, adds a credential, or archives either one needs the Managed Agents beta header, which is `managed-agents-2026-04-01`.